**Where a `uprof_` ID comes from in Python**

An ID that looks like `uprof_01HV9Z` identifies a user profile, which tells Anthropic whom to bill under Linked billing, a beta feature of Claude Platform OAuth. To get one for a customer that your system knows as `cust_2abc3def`, nest that value under `external_user_details` as `reference_id` and add a name. The Anthropic Python SDK method that accepts these arguments and returns the `id` is `client.user_profiles.create`.

```python
client = anthropic.Anthropic()

profile = client.user_profiles.create(
    name="Example Customer Inc.",
    external_user_details={"reference_id": "cust_2abc3def"},
)

print(profile.id)  # such as uprof_01HV9Z
```